A reviewer at a podcast-production service cannot find the conversation record for a request from last Tuesday. She searched the company's storage, then tried over HTTP, and came up empty both times. The change log shows that someone had turned the Compliance API off for that afternoon.

That explains the gap. On Claude Platform, under the Enterprise Frontier Safeguards beta, a request sent while the Compliance API is off has no Transcript. None appears in the Case bucket, the customer-owned storage where Anthropic writes readable Safety Cases and Transcripts, and none is available through the Safety Cases API. Switching from one channel to the other does not help.

Transcripts and the company's own logs are what a team investigates a Safety Case with, so the service keeps the Compliance API on from now on, including during maintenance work.